An operations lead at an online lender watches reviewers spend about half an hour on each suspicious application and wonders how far that time could fall with automation. Anthropic's case study of Inscribe gives one reported figure. Inscribe, which builds Claude-powered AI Risk Agents for banks and fintechs, used Claude to reduce fraud review time 20x, from 30 minutes to 90 seconds. The agents automate fraud detection, document verification, and risk analysis, which are steps that would otherwise sit in a manual review queue. The number is Inscribe's result as reported in Anthropic's case study, so the operations lead can read it as what one company achieved with Claude.